**Q: Code review comment: "is this model string an alias or a pinned snapshot?" I don't know what either word means for Claude models. What should I read?**

Read "Model IDs and versioning" on Claude Platform: https://platform.claude.com/docs/en/about-claude/models/model-ids-and-versions. It explains how Claude model IDs, aliases, and pinned snapshots work, which covers both terms your reviewer used.

The string under review is the model ID, the identifier that names a model, and it can differ by platform. Claude Opus 5.5 is an example:

| Platform | Model ID |
| :---- | :---- |
| Claude API | `claude-opus-5-5` |
| Amazon Bedrock | `anthropic.claude-opus-5-5` |
| Amazon Bedrock (bedrock-runtime) | `global.anthropic.claude-opus-5-5` |
| Microsoft Foundry | `claude-opus-5-5` |

Note which platform your code calls, then use the versioning page to answer the alias-or-snapshot question.